**`CLAUDE_CODE_DISABLE_MOUNTED_DRIVE_RM_PROMPT` leaves critical paths guarded**

`CLAUDE_CODE_DISABLE_MOUNTED_DRIVE_RM_PROMPT=1` removes Claude Code's mounted drive prompt, the one raised by recursive `rm` commands on paths such as `/mnt/data`. Critical paths, which Claude Code guards against removal with a separate check, are unaffected. Both `/mnt` itself and your working directory itself remain critical paths. In Manual mode with an allow rule for `rm`, an `rm -rf` on either one therefore still produces a permission prompt, and the command runs once you approve it.